Anthropic Sandbox Runtime (`srt`) handles read access with a deny-then-allow pattern. Reads are allowed everywhere by default. A broad region such as `/Users` can be denied, and specific paths inside it, such as `.`, can then be re-allowed, because `allowRead` takes precedence over `denyRead`. One condition applies: a `denyRead` entry that is more specific than the `allowRead` region it falls inside stays denied. For example, `denyRead: ["**/.env"]` or `["./secrets"]` remains in force alongside `allowRead: ["."]`.